On her laptop, Priya has grown used to Claude knowing her current branch and recent commits from the first message. When she starts the same documentation cleanup in a Claude Code cloud session, she suspects that this information is missing, so she opens her settings file and confirms that `includeGitInstructions` is `true`.

Her configuration is fine. The information she has in mind is the git status snapshot, which Claude Code reads when a conversation starts and which lists the current branch, the main branch, the git `user.name` value, `git status` output and recent commits. Cloud sessions never include that snapshot, whatever the value of `includeGitInstructions`.

Setting the key to `true` covers both the built-in commit and pull request workflow instructions and the snapshot, and the cloud exception applies to the snapshot. Editing the key will not bring the snapshot into a cloud session.